Marco leads a platform team that took over several services from a group that has since moved on. His engineers spend most of their week changing code that someone else wrote, and he wonders whether a training session on an AI coding tool would address that kind of work or assume a fresh project.

The Virtual Claude Code Workshop, which Anthropic presents with Tenex, is intended for teams like his. It is described as a 1.5 hour product experience "for engineers who ship in codebases they did not write." The audience it names covers platform, product and infrastructure engineers, along with the teams that own what runs in production. Its stated focus is the product, the people who build it, and the work engineers do every sprint. Marco's engineers fit that description, and attending would take each of them 90 minutes.